**Leaving a project thread to work on a local site**

Rafael, a lab coordinator, works in a thread of a project with a project chat in Claude Desktop on third-party (3P). He wants Claude to go through records on `inventory.lan` during his meeting, but the built-in browser asks before each action on private network sites.

In Claude Desktop 20.12914.0 or later, Rafael can choose **Allow for this session**. The site needs a private IPv4 address, a single-label name, or a name ending in `.local`, `.lan`, `.intranet`, or `.home.arpa`, so his qualifies. Claude then uses that site in that thread without asking for up to 24 hours or until the app quits, also while nobody is there.

Claude still asks before it runs a script that it wrote on the site, and on a page that embeds another site. The choice isn't offered where `mcpPersistentAlwaysAllowEnabled` is `false`.